Which link appears in an Airwallex payment reminder depends on the invoice type. Only `CHARGE_ON_CHECKOUT` invoices have a `hosted_url` pay page, while a bank transfer invoice, marked `OUT_OF_BAND`, may offer nothing but `pdf_url`. The hosted link is used where it exists and the PDF link where it does not. Since Airwallex Billing lacks an API for emailing invoices, the invoice-chase skill in Anthropic's Small Business plugin delivers these reminders through the mail connector or returns them as copy.